The `accumulator` variable, of type `MessageAccumulator`, is declared ahead of the try-with-resources block in the Anthropic Java SDK streaming pattern. Only the `StreamResponse` lives inside the block's resource clause. This placement keeps the accumulator, which builds Claude's final message from the events, in scope after the closing brace.

```java
MessageAccumulator accumulator = MessageAccumulator.create();
try (StreamResponse<RawMessageStreamEvent> streamResponse = client.messages().createStreaming(params)) {
    streamResponse.stream().forEach(accumulator::accumulate);
}
Message message = accumulator.message();
```

By that point the stream has been fully read, which `message()` requires; otherwise it throws.